**Model line versus model version on Claude Platform**

A model line is the family that a Claude model belongs to. Since October 1, 2026, the Models API has exposed it as the `line` field on `GET /v1/models` and `GET /v1/models/{model_id}`. Claude Opus 4.5 and Claude Opus 4.6 both reported `opus`, and a model outside every line reported `null`. The field was meant for grouping models without parsing their IDs.

Grouping is a different job from deciding what a model supports, and two announcements from the same week show why.

The first concerned Dreams, a research preview. On October 1, 2026, it gained support for Claude Opus 5.5, Claude Fable 5.1, and Claude Sonnet 5.5. The announcement named three specific versions, not whole lines, so a support check for Dreams has to compare against the version.

The second concerned thinking blocks. When Claude Sonnet 5.5 (`claude-sonnet-5-5`) launched on September 28, 2026, its thinking blocks were tied to the model and the conversation. They also worked only in the producing account or in one linked to it, a restriction that did not touch blocks from earlier models. The effect was silent: if an unlinked account sent such a block, the API removed it before Claude Sonnet 5.5 saw it, and the request still succeeded. Code that applied one rule to every Sonnet model would either restrict older blocks needlessly or miss the drop.

A stored conversation record can therefore keep the line for display, while logic about thinking blocks uses the exact model ID and the account that produced them.